**A skill that can't open its own files**

A technical writer uses a skill that reads templates bundled with it. It worked last week in Code, the embedded Claude Code interface of Claude Desktop on third-party (3P). Now it fails, and he has started pasting the templates in by hand.

His help desk finds three settings together. Claude Desktop's configuration uses `blockReadsOutsideWorkingDirectories` to limit reads. The Claude Code managed settings set `parentSettingsBehavior` to `"merge"`, which layers Claude Desktop's policy values under the Claude Code policy. That policy also includes `allowManagedPermissionRulesOnly`.

With `"merge"`, `allowManagedPermissionRulesOnly` is one of two Claude Code policy keys that weaken the block; the other is `sandbox.filesystem.allowManagedReadPathsOnly`. It removes the session's read access to its plugin and attachment folders, so skills that read their own files stop working. An administrator who relies on the block fixes this by leaving `allowManagedPermissionRulesOnly` out of the Claude Code policy.